# Reading a request and its response side by side

A developer new to Claude Managed Agents creates an agent, the persisted configuration that sessions later reference, and notices that the response differs from what was sent. The request to `POST /v1/agents` was this:

```json
{
  "name": "Log summarizer",
  "model": {"id": "claude-opus-5-6", "effort": "high"}
}
```

**Why `model` is an object.** The field can be a bare model ID string, but a string has no room for an effort level. Effort goes inside `model`, so the object form is needed. The five level names are `low`, `medium`, `high`, `xhigh` and `max`.

**First difference: the shape of `effort`.** The request used a level string. The response returns the object form:

```json
"effort": {"type": "high"}
```

Either spelling is valid as input, so `"effort": {"type": "high"}` in the request would have meant the same thing. Code that reads a create or update response should expect the object and look at `type`.

**Second difference: extra fields.** The request named only `id` and `effort`. Create and update responses fill in the `model` fields that were left out, using their defaults, so the returned object can hold more than the one submitted. On an update that keeps the same `id`, an omitted `effort` is an exception: the stored level is left alone.

**Where fast mode would go.** The same object carries `speed`. An agent that should use fast mode is written like this:

```json
"model": {"id": "claude-opus-5-5", "speed": "fast"}
```

That setting works only on a model that has fast mode.